Dmitri is reviewing a pull request for the service that lets Claude reach his team's analytics database. The author added a popular token library, left its defaults in place, and wrote "auth done" in the description.

The service is a gateway for Claude Tag's Federated agent access, where Claude proves who it is with a signed identity token (a JWT) instead of a stored credential. A maintained JWT or OIDC library is the right tool, but Dmitri should confirm that five checks happen:

1. **Signature**: a key from Anthropic's JWKS, ES256 only.
2. **Issuer**: exactly `https://identity.anthropic.com/agents`.
3. **Audience**: the value registered for the gateway.
4. **Expiry**: `exp` in the future, allowing up to 60 seconds of skew.
5. **Subject**: one of the organization's own agents.

Most libraries check issuer and audience only when configured to, and libraries don't check the subject at all.